An attempt in server-side fallback, the Claude API beta driven by the `fallbacks` field, is one run of the request on one model. Each attempt starts from the original request plus its own list entry and never inherits from another attempt. `messages`, `system`, `tools`, `tool_choice` and the other fields carry over unchanged. The `max_tokens` of an attempt limits only that attempt's output, so the total output of a stream can be higher.